# Zoom Scribe Scenarios in the Zoom Plugin for Claude

The Zoom plugin is a partner-built Claude plugin for planning, building and debugging Zoom integrations, kept in the anthropics/knowledge-work-plugins GitHub repository. Its `scribe` skill covers transcription with Zoom Scribe and describes six high-level scenarios:

1. On-demand upload transcription
2. Batch S3 archive transcription
3. Zoom recording export plus re-transcription
4. Compliance/QA processing
5. A customer support voice-to-insights pipeline
6. Browser microphone incremental transcripts

Two modes of transcription run through most of these scenarios, and the first two scenarios introduce them.

**Fast mode** is the skill's recommendation when a user uploads one file and expects a transcript immediately. The browser sends the file to the developer's backend. The backend generates a Build JWT, calls `POST /aiservices/scribe/transcribe`, and hands the transcript JSON back to the caller.

**Batch mode** is recommended when call archives or media libraries already live in S3. The developer builds a request with an input prefix and an output prefix, then submits it with `POST /aiservices/scribe/jobs`. Job state is tracked by webhook or by polling, and `/jobs/{jobId}/files` reports success or failure for each file. The outputs are then ingested into search, analytics or storage.

The sixth scenario marks where the skill's territory ends. Uploading microphone audio from a browser in repeated chunks is, according to the skill, best kept as a lightweight demo or a constrained fallback, and it should not be chosen first for a true live-transcription product. A requirement for truly live media stream ingestion, or for lower-latency continuous audio, is routed to `rtms` rather than handled with `scribe`.